The general counsel of a private company gets a software-generated list of contracts that mention a change in ownership. Her chief financial officer asks whether the list settles which ones the acquisition will disturb.

It does not, according to the ai-tool-handoff skill in Anthropic's corporate-legal plugin (claude-for-legal repository). The skill says Luminance and Kira are good at one thing: "reading 500 contracts and finding every change-of-control clause." It rates them less good at judgment, such as deciding whether a particular change-of-control provision is actually triggered by the deal's structure. The skill divides the work along that line. Bulk extraction goes to the tool, a quality check is run on what comes back, and a separate judgment step asks whether each flagged provision is triggered by this deal.